**I use a screen reader and I'm trying Claude Code in VS Code for the first time. Will it tell me when Claude replies or needs permission?**

Yes, from Claude Code 2.1.236, which added screen reader support for the transcript in VS Code. It makes live announcements for four kinds of events: replies, permission requests, errors and status changes. The release also added per-turn heading navigation, so you can move through the conversation turn by turn using headings. The changelog marks this entry as a VS Code feature.